**Different organization shown, and no managed profile to remove**

Sometimes a new device displays the wrong organization after an administrator copies a user's Claude Desktop on third-party (3P) data to it, yet a search turns up no managed profile keeping the device off the Enterprise Admin Console. With nothing to remove, the remaining step belongs to the user: select the right organization, then sign in if prompted. That selection is made in the account menu, found at the bottom of the sidebar. This applies to devices configured through the Enterprise Admin Console.